Nadia, a SharePoint administrator at a seed supplier, deleted an outdated price sheet and removed a sales rep's access to its folder. The rep later mentions that Claude is still working from the old sheet on his laptop.

For some files and email attachments, Claude can request the original through the Microsoft 365 connector and save a copy in the cloud environment or on the computer where it's running. This applies to work or school accounts, is rolling out gradually, and isn't available to every organization.

A saved copy is outside Microsoft 365. Deleting the file there doesn't change the copy, and neither does changing someone's access, a retention policy, or a data loss prevention (DLP) policy. If Nadia's organization uses inference hooks, a hook sees the saved file's name and path, not its contents. It can then see text Claude reads from the file.